Client-side fallback has partial reach on Claude Haiku 5.5: it retries only some of the refusals that occur in a stream. The feature runs in the Claude SDK, sends a request that a safety classifier refused to another model, and adds that model's events to the open stream. The Client-side fallback reference gives the retried refusals for each SDK. Server-side fallback can't fill the gap, because Claude Haiku 5.5 doesn't support it.